Marta maintains a billing service on GitLab. She typed `/ship origin/develop` in Claude Code, the command that opens a merge request, reviews the change, and then has Claude keep working on it from her session. A message appeared containing `rejected your token`.

That wording means Claude can't see a check or a comment on the host. The same applies to `rejected your sign-in`, `refused access to this repository`, `refused git's saved`, and `refused your saved sign-in`, whether they show when `/ship` starts or later while Claude follows up.

Marta needs to replace her saved token. The steps are listed under the message, and typing `/steward` brings them up again. Once the new token is in place, she retypes the `/ship` or `/steward` command that first printed the message, in her case:

```
/ship origin/develop
```